A customer writes in to praise a fiber internet installer and asks where a positive review can be sent. Before anyone answers, the message has to be matched to a category that the support team defined in advance, which in Anthropic's example prompt is `Support, Feedback, Complaint`. Having Claude analyze the content and pick such a category is ticket routing, and it counts as a classification task. Issue type is only one basis for the categories, since urgency, required expertise and other relevant factors can define them too.